The math-proof plugin's siege skill gives its orchestrating Claude session a strictly procedural job. The session is told to run the protocol's steps exactly, keep the files in order, and act on the one mechanical verdict that the bookkeeping script prints. It must never skip, merge or reorder steps because the problem looks easy or hard. The skill adds: "Work unattended to the end: there is nobody to answer questions."